Suppose administrators get one list of tools and regular members get another in an app that uses Claude API prompt caching. Requests from users with different lists diverge at the very start of the prompt, since tool definitions are rendered first, at position 0. With no common prefix, those users share nothing in the cache. In code review, this silent invalidator looks like `tools=build_tools(user)`, where the returned set depends on who is asking.